**We've moved our agent sessions onto self-hosted workers, but we aren't under Legacy ZDR. Does the zero data retention exception still reach us?**

It doesn't, going by the listed terms. Claude Managed Agents is "Not eligible" for zero data retention (ZDR), and the single exception reads "self-hosted Managed Agents under Legacy ZDR." Two conditions have to hold together: the deployment is self-hosted, and it is under Legacy ZDR. You meet the first and not the second, and self-hosting alone is not listed as ZDR eligible.

Your sessions therefore follow the default. They are stateful resources, and their transcripts persist until you delete them. This applies to the Managed Agents beta endpoints `/v1/agents`, `/v1/sessions` and `/v1/environments`.